**What `execution_identity` means for an agent's sessions**

`execution_identity`, set when a Claude Managed Agents agent is created on Amazon Bedrock with the beta `POST /anthropic/v1/agents` endpoint, names an IAM role in your account. A session of that agent can take this role when its create-session request names no role. The field places no limit on session roles, because a create-session request is free to name a different one. It is also distinct from the execution role of the session's sandbox.